Knowing how a Claude Managed Agents (beta) call looks in cURL, or in an SDK for some other language, does not establish what the Java version is called or how it behaves. A developer who needs a class, method, namespace, field or behavior outside the common flows should not infer it from those shapes. The way to verify it is to check the Anthropic Java SDK repository or the docs page covering that feature.